A marketing operations team keeps its standard answers in a long Notion page that five people edit. Amara wants Claude to use that page in #marketing-requests without maintaining a second copy.

Claude Tag can read a runbook (a team's document of settled answers) kept as a document when two conditions hold: an admin has connected the app that holds it, and the connection's account can see the document. With both in place, Amara points at it from the **Channel instructions** field on the Slack channel's Configure page:

```text
Answer requests in this channel from the team's triage runbook: <link to the runbook doc>. Read it before answering. If a request isn't covered there, mention <your on-call person's handle> so they can pick it up.
```

She fills in the link and the handle. The team keeps editing the page in Notion.